A build engineer needs to add a library for a hand-written helper, and he also wants to know how old a compiler the project must still support.

In Anthropic's anthropic-sdk-rust repository, the CLAUDE.md contributor guide says the answer depends on which code needs the library. A dependency of generated code is changed in the generator. Other features, dependencies and examples are added to `Cargo.toml`, with dependencies sorted by name. His case is the second kind, so he edits `Cargo.toml`, places the entry in name order, and then runs:

```sh
./scripts/lock
```

The oldest supported compiler is the `rust-version` value in `Cargo.toml`, and CI builds with it, so his change has to compile there. The crate's own version lives in two files, `Cargo.toml` and `Cargo.lock`.